**Q: A colleague told me the Base case in Anthropic's dcf-model skill ties terminal growth to GDP, somewhere around 2.5 to 3 percent. Is she right?**

She is. The dcf-model skill in the financial-services repository specifies GDP-aligned terminal growth of 2.5-3.0% for the Base case, the middle scenario in its Bear/Base/Bull framework for discounted cash flow models.

Four other assumptions complete that case. Revenue growth follows consensus or management guidance. Margins expand moderately, based on operating leverage. The weighted average cost of capital (WACC) is the current market-implied figure, and capital expenditure (CapEx) assumptions are standard. Entering 2 in the workbook's case selector cell picks the Base case.